A letter from a former distributor lands on the desk of Priya, the only litigation lawyer at a furniture maker, and her general counsel wants to know by afternoon what the company could do about it. She runs `/demand-received`, a skill in the litigation-legal plugin of Anthropic's claude-for-legal repository that triages inbound demand letters.

The skill instructs Claude to present 3-4 response options, each with its tradeoffs, and then to recommend one and be specific about why. It defines four options: A is a substantive response, B is a holding letter, C is a settlement response, and D is ignore + preserve. The skill names treating all demands alike as the failure mode, since a small fraction need escalation and most can be handled with a structured response or a holding letter. In the written triage, the recommendation is flagged `[SME VERIFY: counsel to confirm before executing]`, so the decision remains Priya's.